Label names are missing from upload events in the Compliance API's Activity Feed, even when an event carries Microsoft Purview sensitivity labels (a beta feature for Claude Enterprise organizations). The stored name, `label_name`, can come back from Get file metadata or Get chat messages only. A consumer of the feed that wants the labels themselves, identified by their `label_id` GUIDs, should look at three activities: `claude_project_document_uploaded`, `claude_project_file_uploaded`, and `claude_file_uploaded`.